Organizations on Claude Platform (Claude Console) cannot look up Connectors, the remote MCP servers an organization has added, through the Claude API's Get Connector endpoint, and neither can organizations where HIPAA readiness is enabled. The limit comes from the Connectors API, the interface that Get Connector (`GET /v1/organizations/connectors/{connector_id}`) is part of. That API is still in beta, and Claude Enterprise is the only type of organization it serves.